With her thesis submitted, Aiko has about thirty chats in the Claude app about citation formats and chapter outlines. She has been removing them one by one, opening each chat, clicking its name at the top and choosing "Delete", and she is tired of it after five.

The Claude app can delete multiple conversations in one action. Aiko does this instead:

1. She hovers over the left side of the window and selects "View all", which opens Recents, her list of conversations.
2. She hovers over each thesis chat she wants removed and checks the selection box that appears.
3. Once the chats are selected, she clicks the "Delete Selected" button.

The remaining twenty-five can all be checked first and then deleted with that single button.